**Worked example: asking Claude for the current time with a tool (Python, Vertex AI)**

This example comes from the Claude Academy course on Claude with Google Cloud's Vertex AI. An application has a function named `get_current_datetime` and wants Claude to be able to use it. Three objects already exist in the program: `client`, the API client; `model`, the name of the chosen Claude model; and `get_current_datetime_schema`, a JSON schema that describes the function.

The request starts with an ordinary user message, then adds one argument to the Messages API call:

```python
messages = []
messages.append({
    "role": "user",
    "content": "What is the exact time, formatted as HH:MM:SS?"
})

response = client.messages.create(
    model=model,
    max_tokens=1000,
    messages=messages,
    tools=[get_current_datetime_schema],
)
```

The `tools` argument is what enables tool use. Its value is a list, even when only one function is on offer, and each entry is a JSON schema describing a function that Claude can call.

In this example, the assistant message that comes back includes a ToolUse block, the piece of a response that carries instructions for a tool call. The block names `get_current_datetime` as the function and gives one input, `date_format`, with the value `"%H:%M:%S"`. The user asked for HH:MM:SS in plain language, and the input expresses that request as a parameter value.

At this point the function has not run and no time has been read. The block states which tool to call and which parameters to pass. The application's own Python code has to pull that information out of the block and execute `get_current_datetime` with `date_format` set to `"%H:%M:%S"`.